Reaching a solve rate of about 96% on 463 problems from Anthropic's SWE-bench Pro subset cost either $1.39 or $0.75 per solved task, depending on the model. Claude Fable 5.2 at `high` effort took the higher price for 96.3%. A little over half that amount bought 96.5% from Claude Opus 5.5 at `xhigh` effort. Lower Opus 5.5 settings were cheaper still: $0.30 for 95.5% at `high`, and $0.22 for 93.1% at the default.